Claude Haiku 5.5 uses the newer tokenizer that was introduced with Claude Opus 4.7 and is shared by Claude 4.7 and later models. A tokenizer is what splits text into the tokens that are counted. Under this one, the same text counts as approximately 30 percent more tokens than it does on Claude Haiku 4.5, so token counts measured on Claude Haiku 4.5 understate what Claude Haiku 5.5 counts.